Devon, a freelance web developer, began typing to Claude about a client's site redesign, then had to get up and pack for a trip. He assumed that continuing out loud meant opening a fresh chat and explaining the whole project again.

He doesn't need to start over. Claude's voice mode, a beta feature for spoken conversations on all plans, lets him switch seamlessly between text and voice within the same conversation. The previous context carries over, so nothing is lost in the switch.

Devon can tap the sound wave symbol to carry on by speaking while he packs. When he needs to give Claude something exact, such as a URL or a piece of code, he can return to typing in that same conversation. Voice mode works on Claude Mobile (iOS and Android), Claude Desktop, and the web.